Marisol is sketching an integration between Claude Code and her newsroom's publishing system. Her whiteboard has three wishes: Claude should be able to do things such as file a draft, her reporters should have reusable wording for common requests, and Claude should be able to get at stored data such as the style guide. She wonders whether that means three different technologies.

One MCP server can cover all three. An MCP server is a program that connects Claude Code to outside services through the Model Context Protocol, and it can expose functionality to Claude through three main components. Tools are for taking actions, Prompts are for templates, and Resources are for accessing data. Marisol's draft filing maps to a Tool, the reusable wording maps to a Prompt, and the style guide maps to a Resource.